# Code Review: Logging the Result of a Federation Rule Update

The Python helper below receives the parsed JSON body of a 200 response from the Claude API's beta endpoint `POST /v1/organizations/federation_rules/{federation_rule_id}`. That endpoint edits a federation rule, which binds an external OIDC identity to Anthropic, and it needs an `org:admin` OAuth token rather than an Admin API key.

```python
def summarize(rule):
    return f"{rule['name']} -> {rule['workspace_id']}"
```

**Comment 1: log the identifier.** The `name` can be replaced by an update, so the line should also carry `id`, the value that goes in the URL path. In the reference example it has the `fdrl_` prefix: `fdrl_01SDCCSbTxrXDpWc1phhtcfK`.

**Comment 2: `workspace_id` is one of three fields.** The rule object reports where it is enabled through the boolean `applies_to_all_workspaces`, the single string `workspace_id`, and the array of strings `workspace_ids`. A rule with `applies_to_all_workspaces` set to true covers every workspace in the organization, including ones created later, and the original line never shows that.

**Comment 3: record when and who.** The object includes `created_at`, `updated_at` and `archived_at`, paired with `created_by_actor_id`, `updated_by_actor_id` and `archived_by_actor_id`. The timestamps are strings such as `2024-10-30T23:58:27.427722Z`. For a log of updates, the `updated_` pair is the relevant one.

Suggested revision:

```python
def summarize(rule):
    keys = [
        "id", "name",
        "applies_to_all_workspaces", "workspace_id", "workspace_ids",
        "updated_at", "updated_by_actor_id",
    ]
    return {key: rule.get(key) for key in keys}
```